Rafael is about to push a configuration that ties every laptop's Claude Code to his company's Enterprise Admin Console. Many of his mobile developers still have Anthropic API keys left over from early experiments, and a handful of machines already carry a setting named `allowedAdminConsoleOrgUUIDs`.

Both details affect how he rolls out `forceLoginOrgUUID`, the Claude Code managed setting that makes a computer follow the organization's console and refuse other organizations. Before deploying it, he asks developers to remove their Anthropic API keys, because with this setting in place Claude Code doesn't start a session that has one. For the machines that use `allowedAdminConsoleOrgUUIDs`, he doesn't swap anything: he keeps that setting in place of `forceLoginOrgUUID` on those computers.